Pulse dashboards in a Duvo workspace can be reached from Claude, and the tools involved include one for attaching a dashboard connection and one for answering a dashboard question. Their exact identifiers are `attachPulseDashboardConnection` and `answerPulseDashboardQuestion`. Both belong to Duvo, the plugin listed at claude.com/marketplace/plugins/duvo-mcp for creating, monitoring and managing Duvo automations.